**Code review: an error handler for fallback credit retries**

The handler under review retries refused Claude API requests on a fallback model, passing the token from fallback credit (beta, `fallback-credit-2026-07-01`) so that the first model's cache reads are credited. On any 400 response it throws the token away and resends. That loses credit that could be recovered, and it misdiagnoses some failures.

**Comment 1: check the prefix first.** All token errors begin with `fallback_credit_token:`, and they are 400 `invalid_request_error` responses unless documented otherwise. A 400 lacking the prefix is the fallback model's own validation, so treat it as a problem with the request.

**Comment 2: keep the token when fields are named.**

```text
fallback_credit_token: {fields} must be omitted from the retry to redeem the token
```

Here the refused request used settings that the fallback model doesn't accept. Delete the fields listed in the message and send the same token again.

**Comment 3: strip `fallbacks` from the retry.** The handler copies the whole original body, including `fallbacks` when present. A retry that sets it alongside a token fails:

```text
fallback_credit_token: cannot be combined with `fallbacks`
```

Removing `fallbacks` is the fix.

**Comment 4: the model is hard-coded.** If it isn't a permitted fallback model for that refusal, the response is:

```text
fallback_credit_token: is not valid for model `{model}`
```

Switching to a permitted model preserves the token. Dropping the token is the alternative.

**Comment 5: expiry is where the current behavior is right.** `fallback_credit_token: has expired; retry without it` means over 5 minutes have passed, and a retry with no token is the correct response.